**Q: I set a custom data location in the Claude Science desktop app on Windows. Which folder does `claude-science uninstall --purge` wipe, and will it prompt me?**

That depends on your version of the now-closed app, so run `claude-science --version` first.

- **0.1.73 and later** list what they delete and ask you to type `yes`. They delete `%USERPROFILE%\.claude-science`, with your sign-in, your environments, and any projects from before you set another data location. A data location outside that folder is kept.
- **0.1.72 and earlier** don't ask. They delete the folder shown under **Settings > Storage > Data location**. If that's another folder, `%USERPROFILE%\.claude-science` stays.

Either way the deletion is permanent, includes your own files in the deleted folder, and skips the Recycle Bin.